**Half our customers use their own tokens. Turn off operator-only authentication now?**

*I like the safety gain and would rather not wait for the migration to finish.*

Wait until every customer's requests use their own access token. Operator-only authentication is the Linked billing default (Claude Platform OAuth, in beta) that lets your operator service account bill a linked customer without their token. With it off, a customer's own access token is the only thing that can bill them, so unmigrated traffic would be refused.

After migration, weigh the cost as well. All customers' requests then depend on token refreshes. Whatever halts refreshes, such as turning off **Offline access** or clearing the app's default workspace, makes every customer's requests fail as their access tokens expire.